**The two kinds of design system**

Design systems, the brand folders that Claude uses for designs and decks in Claude Desktop on third-party (3P) 5.11492.0 or later, come in two kinds. One lives on a single computer: any user sets it up in Settings, only that user can use it, and it is updated by choosing the folder again or by asking Claude. The other is for the organization: an admin sets it up as a plugin, it reaches all users whom the admin's settings reach, and the admin updates it by publishing a new version and changing the commit in the settings. A user can have both and choose which one Claude uses.